A solutions analyst has a clear idea for an agent that triages incoming requests but has never set up agent infrastructure. She wants to start by writing down what it should do in ordinary sentences.

Claude Managed Agents can be set up through Claude Code or through the Claude Developer Console at platform.claude.com. The Console's quickstart fits her case: she can start from an agent template or describe the agent in plain language. Anthropic says the quickstart then turns that into a production-ready agent that can be secured and deployed in minutes.

A few steps later, the agent is created, the environment (the execution context it runs in) is configured, and a session, meaning one run, is live. The Console streams the run as it happens.